An empty connector listing means unknown, not "nothing is connected". That reading applies when Claude prepares a client review document and wants to know which systems it can reach. Two behaviors justify it: the message "No installed connectors found" can appear while several connectors are live and working, and some clients show a card to the user instead of handing back data. The tool in question is `ListConnectors`, and the `/pre-meeting` skill of Anthropic's Claude for Financial Advisors plugin lets it explain a missing system but never prove that one is missing.